**Does `lapsed` mean the attestation's review date passed?**

*Saw `action: lapsed` on a Security posture activity in our SIEM and figured it simply expired.*

That's a misreading. On an `org_security_control_attestation_updated` activity from the Compliance API Activity Feed, `lapsed` means the attestation ended automatically because the control's check result, or its current value, differs from the one the attestation was saved on. It does not signal that an end date (`review_date`) went by. Take it as a prompt to review the control that the activity names. This pseudocode rule finds these activities:

```sql
type == "org_security_control_attestation_updated"
AND action == "lapsed"
```

A `lapsed` activity can come late, so window the rule on when you stored it.